Rafael designs the login screen for a music-production tool, and the whole screen is near black. His company is letting people use their Claude account to sign in through its remote, Verified connector, and he wonders whether the new button comes in only one look.

It comes in two. The Claude sign-in button for connectors, part of the beta feature that adds Claude as a sign-in option, has a light version and a dark version. Each one places the Claude logo before the words, as in "Continue with Claude" or "Sign in with Claude". Developers use either the light or the dark button, so Rafael can try both against his background and keep the one he prefers. The HTML and CSS, the colors and the logo file are available in the Claude buttons documentation.